A shopkeeper in India has a pending dispute and wants to find out when he is next due in court, using only his phone. Adalat AI's WhatsApp chatbot answers that kind of question. It is built on the Claude API, and Anthropic's case study calls it India's first AI-powered national case information helpline. Anyone in the country can use it to search for their court case, check its status, review the case history, see the next hearing date and download orders. The shopkeeper would search for his case in the chat and then look at the hearing date. The helpline runs on a platform that more than 500 million people in India already use daily.